A company approved to offer the Enterprise Frontier Safeguards beta to its customers may run several organizations, and only the one carrying customer traffic is treated differently. Whether the company uses Claude Platform, Claude Platform on AWS, or Claude Models on Google Cloud (Anthropic managed), that organization alone gets a separate set of rules for recording access by Anthropic personnel. The rules in question are those of Access Transparency.